**Test setup started failing after I added an expiration rule. Are the two connected?**

*The bucket passed before. All I did was edit the lifecycle configuration by hand.*

Yes. A customer-owned Amazon S3 bucket for Enterprise Frontier Safeguards (EFS, beta) fails **Test setup** if you add a lifecycle rule that expires or archives objects. It also fails the check that Anthropic runs once a day on buckets that are in use or **Draining**. Turning on S3 Object Lock has the same result for both checks.

There's one supported way to change this bucket's lifecycle rules: set `ReviewExpiryDays`. Don't make any other change to those rules, and keep Object Lock off.